**Q: I'm writing raw HTTP calls to fetch project tag keys, while a teammate uses an SDK and never set any special header. Do I really have to add one?**

Yes. Each request to the Claude API's Get Project Tag Key endpoint (`GET /v1/organizations/apps/project_tag_keys/{project_tag_key_id}`) must carry this beta header:

```
anthropic-beta: ce-project-tags-2026-10-09
```

Your teammate didn't have to set it because the SDKs and the `ant` CLI send it automatically. With curl or your own HTTP client, adding it is your job, and a request that omits it returns `404`. The header goes with the Admin API for project tags, which is in beta for eligible Claude Enterprise organizations and accepts an organization-level Admin API key with the `read:project_tags` scope for this call.